The calculation-assumptions reference for the tax-season-organizer skill, in Anthropic's small-business plugin, comments on the size of two items that the skill's estimate omits. It says the QBI (qualified business income) deduction under Section 199A can reduce federal tax by up to 20%. It also says retirement contributions, such as to a SEP-IRA or Solo 401k, can significantly reduce the self-employment (SE) tax base. Neither is included in the quarterly estimate.